**I'm a PM whose calendar is mostly status updates and stakeholder meetings. Has anyone at Anthropic described what Claude actually changes about that?**

Jess Yan, product manager for Claude Managed Agents, has. In "Product development in the agentic era," she describes product management as "a mix of craft and alignment" and says alignment occupied her week for most of her career: meetings with cross-functional stakeholders and teammates, status reports, and ticket backlogs with her engineering team. Shipping impactful products, she writes, "often felt more transactional than generative." With Claude, Yan says she can pressure test ideas, automate workflows and get unstuck. The result, by her account, is that she finally spends real time with users and her team on craft, which she calls the part of the job that always mattered most.